The math-olympiad skill, from the plugin of the same name in Anthropic's anthropics/claude-plugins-official repository, lists its activation triggers in its description. It activates on requests such as "solve this IMO problem", "prove this olympiad inequality", "verify this competition proof", "find a counterexample" or "is this proof correct". It also activates for any problem that contains "IMO", "Putnam", "USAMO", "olympiad" or "competition math".